**Q: My understanding is that in the body of an Anthropic Cookbook, callouts on why a technique works and where it falls short are optional, but text before and after each code block isn't. Have I got that right?**

You have. The cookbook-audit skill in the anthropics/claude-cookbooks repository, used to audit these notebooks, requires main content organized by logical steps or phases. Each step has clear section headers, explanatory text before code blocks saying what is about to be done, the code examples, and explanatory text after code blocks saying what was learned. Expected outputs are included where relevant. The only item marked optional is the understanding callout, which covers why the approach works, when to use it, and its limitations.